# How to build and register a local Claude Code plugin marketplace

A Claude Code plugin marketplace is a catalog of plugins described by a `.claude-plugin/marketplace.json` file. You can build one and try it on your own machine before hosting it. The full loop is to create the directory, add a plugin, write and validate the file, register the marketplace, install the plugin, and confirm that it loaded. Your users follow the same loop after you host the marketplace where they can reach it.

These steps assume an existing plugin directory called `my-first-plugin`; substitute your own directory and `name` if they differ. Run the commands in your shell, from the place where `my-marketplace/` should be created.

**1. Create the folders and copy the plugin in.**

```bash
mkdir -p my-marketplace/.claude-plugin my-marketplace/plugins
cp -r my-first-plugin my-marketplace/plugins/
```

**2. Check the copied plugin.** Doing this now means that an error later on points at the marketplace and not at the plugin. Success ends with `✔ Validation passed`.

```bash
claude plugin validate ./my-marketplace/plugins/my-first-plugin
```

**3. Save this as `my-marketplace/.claude-plugin/marketplace.json`.**

```json
{
  "name": "my-marketplace",
  "description": "Plugins for my team",
  "owner": {
    "name": "Your Name"
  },
  "plugins": [
    {
      "name": "my-first-plugin",
      "source": "./plugins/my-first-plugin",
      "description": "A greeting plugin to learn the basics"
    }
  ]
}
```

**4. Validate the marketplace, then register it.**

```bash
claude plugin validate ./my-marketplace
claude plugin marketplace add ./my-marketplace
```

In a terminal, the second command prints `✔ Added marketplace: my-marketplace (declared in user settings)`. The words in parentheses tell you that Claude Code recorded the marketplace in your user settings file.

**5. Install and confirm.** Run `claude plugin install my-first-plugin@my-marketplace`, then `claude plugin list` to see that the plugin is enabled.